On an intranet file index, a page is titled `Index of C:\Shared\"Q3 Plans"`. An IT inventory agent on `claude-opus-5-5` keeps receiving that title with extra backslashes, and the developer traces it to one `clean()` helper that escapes quotes and backslashes in both titles and addresses.

The two fields need different handling in the browser use tool (`browser_toolset_20260801`). The application reports tabs through a `browser_state` block, which the API renders into text for Claude. During rendering, the API escapes double quotes and backslashes in each `title`, so a title escaped beforehand arrives double-escaped. A tab's `url` gets no such treatment and is rendered verbatim.

The fix is to split the helper. Titles go in without escaping, though suspicious ones can still be truncated or dropped. Page-supplied URLs get sanitized by the application before they are placed in `tabs`.